**`bootstrapHeaders` and `bootstrapHeadersHelper` in Claude Desktop**

`bootstrapHeaders` is an `object` holding bootstrap request headers, and `bootstrapHeadersHelper` is a `string` for a bootstrap headers helper script. Bootstrap is remote configuration that Claude Desktop gets from a bootstrap URL. Both managed configuration keys were added in v1.32885.1 on 2026-08-18. Those are the MDM names; in JSON they become `headers` and `headersHelper` under `bootstrap`.

```json
{
  "bootstrap": {
    "headers": "<object>",
    "headersHelper": "<string>"
  }
}
```